Two score columns drifting apart across successive tuning rounds is something a report must say in words, not leave for the reader to notice. In eval-driven work on a Claude-powered app, one column scores the train cases that were examined during iteration and the other scores held-out test cases. Reading the pair down the rounds shows how far gains on examined cases carry over to unseen ones. The final report of `/claude-api hillclimb` treats this side-by-side view as the generalization-gap trajectory.